**Q: I run two Claude projects, one for the backend and one for the mobile app. Can Claude in the mobile project look into the backend project and handle its threads?**

That depends on a setting in the backend project. Open its **Project settings**, go to the General section, and find **Let Claude access this project from elsewhere**. It controls whether Claude in your other projects can read this project and manage its threads, the sessions Claude starts for each task.

The setting is off by default, unless you allowed access in Claude Duet. If you never did that, turn it on in the backend project to grant the access. Projects are in public beta on Pro, Max, Ultra, Team, and Enterprise plans.